Stable status and Anthropic-provided: both labels apply to the memory tool, the Claude Platform feature for storing and retrieving files across conversations. It works with all Claude 4 and later models. Supported model IDs include `claude-opus-5-6`, `claude-sonnet-5-6`, `claude-haiku-5-5`, `claude-fable-5-2` and `claude-mythos-5-2`, as well as the dated IDs `claude-haiku-4-5-20251001` and `claude-opus-4-5-20251101`.